**Code review question: a teammate registered SIGTERM handlers for the SDK worker embedded in our webhook server. Approve?**

Request a change. A Claude Managed Agents (beta) SDK worker that runs inside a webhook server must not take over the server's signals. Cancel the worker from the server's own shutdown hook, so that the server keeps control of SIGTERM and SIGINT and stops the worker as part of shutting down.

Your teammate's approach fits a different setup: an SDK worker that is its own process, where `EnvironmentWorker` installs no signal handlers and your code cancels it from a handler. For the embedded case, the shutdown hook is the place.